Java LSP (Eclipse JDT.LS), a Claude marketplace plugin that integrates the Eclipse JDT Language Server with Claude Code, includes two features beyond its completion, navigation and refactoring tools. One is annotation processing support. The other is automatic source resolution for external libraries, meaning that the source of libraries outside the project itself is resolved automatically.